Reads, writes, key operations and any network transfer that applies are charged by the cloud provider in the usual way when a customer keeps its Claude inputs and outputs in its own account. Which service holds the data follows from where the customer uses Claude, and the choices are Google Cloud Storage and Amazon S3. This is the storage arrangement for Anthropic's Enterprise Frontier Safeguards.